# Decision guide: which Zoom Video SDK Linux callbacks pass a handler object?

Some methods of `IZoomVideoSDKDelegate`, the C++ event interface of the Zoom Video SDK for Linux, pass a handler object, and others pass plain values or nothing. This guide follows the API reference in the partner-built Zoom plugin (`anthropics/knowledge-work-plugins`).

**Session events.** Look to `onSessionNeedPassword` and `onSessionPasswordWrong` for an `IZoomVideoSDKPasswordHandler* handler`. No handler comes with `onSessionJoin()`, `onSessionLeave()` or `onError(ZoomVideoSDKErrors errorCode, int detailErrorCode)`.

**Recording and streaming.** A consent handler arrives with `onCloudRecordingStatus(RecordingStatus status, IZoomVideoSDKRecordingConsentHandler* pHandler)`. The reference puts `onUserRecordingConsent(IZoomVideoSDKUser* pUser)` and `onHostAskUnmute()` in the same recording group, without handlers. `onLiveStreamStatusChanged` passes an `IZoomVideoSDKLiveStreamHelper* pLiveStreamHelper` and a `ZoomVideoSDKLiveStreamStatus status`.

**Camera control.** `onCameraControlRequestReceived` passes the user, a `ZoomVideoSDKCameraControlRequestType` and an `IZoomVideoSDKCameraControlRequestHandler*`. Its partner, `onCameraControlRequestResult(IZoomVideoSDKUser* pUser, bool isApproved)`, reports approval as a boolean. `onMultiCameraStreamStatusChanged` passes a status, the user and a raw data pipe, `IZoomVideoSDKRawDataPipe* pVideoPipe`.

**Network.** The handler-bearing callback is `onProxySettingNotification(IZoomVideoSDKProxySettingHandler* handler)`. `onSSLCertVerifiedFailNotification(IZoomVideoSDKSSLCertificateInfo* info)` passes certificate information instead, `onProxyDetectComplete()` passes nothing, and `onUserVideoNetworkStatusChanged` passes a network status and a user.

**Devices.** None of the five device callbacks takes a handler. They are `onMicSpeakerVolumeChanged(unsigned int micVolume, unsigned int speakerVolume)`, `onAudioDeviceStatusChanged`, `onTestMicStatusChanged`, `onSelectedAudioDeviceChanged()` and `onCameraListChanged()`.